The interface `Anthropic\Lib\Contracts\StructuredOutputModel` and the trait `Anthropic\Lib\Concerns\StructuredOutputModelTrait` are both required on a class that defines Claude's structured outputs (schema-following JSON replies) in the Claude PHP SDK. With the two in place, the SDK reads the class's PHP 8 property types, derives a JSON schema from them, and transforms that schema.

```php
use Anthropic\Lib\Concerns\StructuredOutputModelTrait;
use Anthropic\Lib\Contracts\StructuredOutputModel;

class DemoRequest implements StructuredOutputModel
{
    use StructuredOutputModelTrait;

    public string $name;
    public bool $demo_requested;
}
```